**Will adding subagents force a rewrite of my backend?**

*Our service opens a Claude Managed Agents (beta) session per request and streams events to the UI. Product now wants the agent to split big jobs among helpers. I'm dreading a scheduler, a task queue, result merging... how bad is it?*

Your backend keeps doing what it does today: create one session, read one stream. A multiagent session, in which a coordinator agent hands tasks to other agents, involves no orchestration code on your side. The coordinator receives delegation tools automatically, and it chooses for itself when to use them, so your application never decides which helper gets which task. The scheduler and queue you were picturing aren't needed. The change is in the agent's configuration, where a `multiagent` block lists the agents the coordinator may delegate to.